The matter-workspace skill of the `ip-legal` plugin in Anthropic's claude-for-legal repository is meant for multi-client practices. It creates, lists, switches and closes matter workspaces. Each workspace isolates one client or matter, so that context does not leak from one to another. The matching command is `/ip-legal:matter-workspace`, which the plugin's README marks as being for multi-client private practice only.